**Q: One of my connectors in Claude for Excel just says "Connection failed". Where's the actual error?**

The detail is in the Connectors list inside the add-in. In the Claude for M365 Office add-ins (Excel, PowerPoint, Word and Outlook) deployed through Amazon Bedrock, Google Cloud Vertex AI, Microsoft Foundry or an LLM gateway, a connector is an MCP server that your admin configured. "Connection failed" means the add-in couldn't use that server from your machine. To see why:

1. Select the + button at the bottom of the chat pane.
2. Select Connectors.
3. Read the error under the connector marked "Connection failed".

Note the exact wording, because "Failed to fetch" and an HTTP 401 message point to different fixes.